**Pre-Launch Checklist for a Window-Polling Activity Feed Job**

Work through these items before a scheduled job that reads the Compliance API Activity Feed by time range goes to production.

1. **Confirm the scope.** The job's Compliance Access Key or Admin API key must have `read:compliance_activities`.

2. **Record the enablement date.** The feed begins when the Compliance API was first enabled for the organization, and nothing earlier is backfilled. Set expectations for the first load accordingly. If the organization is enrolled in Access Transparency, allow for older Access Transparency events, which are recorded even while the Compliance API is off.

3. **Check the operators on both bounds.** The start of a window uses `created_at.gte` and the end uses `created_at.lt`. Verify that each run takes its `gte` from the previous run's `lt`, which makes windows tile without gaps or overlap.

4. **Check the delay.** The `created_at.lt` value must be at least 1 minute behind the clock when the request is sent, so that activities in the window are already queryable. Security posture activities can take longer than 1 minute.

5. **Plan for stragglers.** Clean tiling does not catch an activity that indexes after its window has closed, since no later window covers it. Deduplicate on the activity `id`, then add one of two safeguards: widen each new window to overlap the previous one by a few minutes, or schedule a periodic reconciliation pass that re-queries an older window.

6. **List everything that shares the rate limit.** The limit is 600 requests per minute for each parent organization, pooled across every key, every linked organization and every `/v1/compliance/*` endpoint. Remote session endpoints carry a second request budget on top of it, while local session endpoints do not.